CA certificates registered for a Claude Enterprise MCP tunnel set which proxy Anthropic trusts. In the TLS session from Anthropic to your proxy, Anthropic verifies the proxy's server certificate against the tunnel's certificate authority (CA) certificates, leaving out any that are revoked or expired. A tunnel with no CA certificate at all receives no connection from Anthropic. Both private keys, the CA's and the server certificate's, stay with you.